# Troubleshooting: OAuth Sign-In Fails for a Remote MCP Server in Claude

These entries cover failures that occur while Claude locates or contacts a connector's authorization server, the service that signs users in and issues tokens.

## "Couldn't reach the MCP server," and the authorization server sees no traffic

**What you observe:** The MCP server receives Claude's initial request, nothing arrives at the authorization server, and the connection fails with "Couldn't reach the MCP server."

**Cause:** This is a common sign of a discovery failure. Claude learns the authorization server's location from the protected resource metadata document, and both routes to that document are broken. The `401` lacks a `WWW-Authenticate: Bearer resource_metadata=…` header, and the well-known paths on the MCP server's origin return `404`.

**Check:** Inspect the `401` for the header. If it's absent, request the paths that Claude probes in that case: `/.well-known/oauth-protected-resource/<your-mcp-path>` first, then `/.well-known/oauth-protected-resource`. Probing is only a fallback that depends on the platform serving `/.well-known/*`, so adding the header pointer is the better repair.

## The MCP server is reachable, but a firewall guards the identity provider

Claude sends discovery requests to the authorization server from the same IP range that it uses for the MCP server. A web application firewall (WAF) in front of the identity provider can therefore break the flow even though the MCP server answers normally. Confirm that the WAF lets Anthropic's published egress range through.

## The token request fails with `AADSTS9010010`

This error appears when the authorization server is Microsoft Entra ID and the MCP server URL isn't registered as an Application ID URI on the Entra app registration. Register the URL there.